How many drawings does a tiny animated pet need, and how does the device know which one to show? Tomás, a children's book illustrator, asks this because he would like his own hedgehog on the ESP32 desk pet from Anthropic's claude-desktop-buddy repository and wants a finished example to study first.

The example is the bufo character pack in `characters/bufo`. It contains fifteen GIFs of a frog and a manifest. The desk pet has seven states, and the manifest is what maps the GIFs to those states. The numbers differ because a state can have more than one clip: in the bufo pack, the idle state has nine variants. Tomás can look at the fifteen files alongside the manifest in that folder to see how the images are assigned to the seven states.